`PreCompactHookInput` and `PostCompactHookInput` are the TypeScript Agent SDK inputs for the `PreCompact` and `PostCompact` hook events. They share a `trigger` field whose value is `"manual"` or `"auto"`. Each adds one field of its own: `custom_instructions`, a string or `null`, on the pre-compaction input, and `compact_summary`, a string, on the post-compaction input.

```typescript
type PreCompactHookInput = BaseHookInput & {
  hook_event_name: "PreCompact";
  trigger: "manual" | "auto";
  custom_instructions: string | null;
};

type PostCompactHookInput = BaseHookInput & {
  hook_event_name: "PostCompact";
  trigger: "manual" | "auto";
  compact_summary: string;
};
```